**`cache_impact.mcp_servers_added` and `mcp_servers_removed` (TypeScript Agent SDK)**

`cache_impact` is a field of the `reloadPlugins()` response in the TypeScript Agent SDK, present only alongside `held: true`. That happens when `holdOnCacheImpact` (Agent SDK v0.3.268 or later) held a reload to protect the prompt cache. Inside it, `mcp_servers_added` names the plugin MCP servers that the reload would register, and `mcp_servers_removed` names those it would drop. Both arrays contain scoped names in the form `plugin:<plugin>:<server>`. The names are plugin-authored, so validate them before showing them.